`version` set to a `skver_` ID pins a custom Agent Skill in a Claude Messages API request. You get the ID from the response that created the version or from the List Skill Versions API. It is always a string, so put it in quotes in JSON or YAML, even when it looks numeric. In Python, the `container` value for a pinned Skill is:

```python
container = {
    "skills": [
        {
            "type": "custom",
            "skill_id": "skill_01AbCdEfGhIjKlMnOpQrStUv",
            "version": "skver_01AbCdEfGhIjKlMnOpQrStUv",
        }
    ]
}
```